Transient does not mean always retryable in the Compliance API. Statuses 502, 503, 504 and 529 normally get retries with exponential backoff, yet the response can tell the client not to retry, and three cases are exceptions to that backoff rule (Security posture errors, a delete not run, and local sessions temporarily unavailable). A 500 depends on what the response says as well. In both situations the client inspects the header `x-should-retry`, where `false` rules out retrying a transient error.